Who ran the search decides which result format appears in a Claude API conversation. If application code did the lookup through a custom search tool, the answer is always a standard `tool_result` containing `tool_reference` content blocks, each naming a discovered tool. If Anthropic's servers did it through the built-in regex or BM25 tool search tool, the response contains an internal server-side format that custom implementations shouldn't imitate. That built-in format is the `tool_search_tool_result` block.